An automation that updates Plugin settings at a Claude Enterprise manufacturer logs only "HTTP 403" when a call fails, which leaves Sofia, its maintainer, with little to go on.

She can log more. The Set Plugin Installation Setting endpoint of the Claude Plugins API (`POST /v1/organizations/plugins/{plugin_id}/installation_settings/{target}`) can return the error code `sandbox_egress_restricted` with HTTP status 403. The code is the value of `error.details.error_code` in the response body, so it will not show up in a log that records only the status.

Sofia should parse the body of a failed response, read `error.details.error_code` and record it beside the status. Her handler still needs a general branch, because the endpoint can also return the general HTTP errors. The Plugins API is for Claude Enterprise organizations only, and not for those with HIPAA readiness enabled.